**Lecture notes: one full list and four shorter ones**

Per-message effort changes Claude's effort level in the middle of a conversation through a system message, leaving the request's top-level value alone so that the prompt cache is kept. It is a beta feature of the Messages API, and its model coverage is easiest to learn by starting from the largest list.

That list belongs to the Claude API and holds ten models from five families. Fable contributes two (Claude Fable 5.2 and 5.1) and Mythos two (Claude Mythos 5.2 and 5.1). Opus contributes three (Claude Opus 5.6, 5.5 and 5), Sonnet two (Claude Sonnet 5.6 and 5.5), and Haiku one (Claude Haiku 5.5).

Claude Models on Google Cloud and Microsoft Foundry (hosted on Anthropic) carry the same ten. Google Cloud comes in an Anthropic managed form and a Google managed form, and the two are identical in their per-message effort support.

The remaining platforms list fewer models:

| Platform | Models in beta |
| --- | --- |
| Claude Platform on AWS | 8 |
| Amazon Bedrock (`bedrock-runtime`) | 6 |
| Microsoft Foundry (hosted on Azure) | 5 |
| Amazon Bedrock | 3 |

Microsoft Foundry shows that hosting can matter where Google Cloud's management choice does not. Going from the Anthropic-hosted option to the Azure-hosted one halves the list. What remains is Claude Opus 5.5, Opus 5, Sonnet 5.6, Sonnet 5.5 and Haiku 5.5. Both Fable models (5.2 and 5.1), both Mythos models (5.2 and 5.1) and Claude Opus 5.6 are missing from the Azure-hosted list, so an application on any of those five cannot count on per-message effort after such a move.